**Why a member's file count can exceed what they uploaded**

A member who uploads one PDF or image to a claude.ai chat while code execution and file creation is on often adds two files to their analytics total. Pasting long text into Chat usually adds one, and images returned by Claude's tools during its work add to the total as well. Files that Claude hands over to the member in Chat usually add nothing. The total is the number of distinct files linked to the user, exposed as `chat_metrics.distinct_files_uploaded_count` by `GET /v1/organizations/analytics/users` for Claude Enterprise organizations using a `read:analytics` key.